A biostatistician is handed a draft protocol and asks where its enrollment number came from and what assumptions sit behind it. In the clinical-trial-protocol skill from Anthropic's anthropics/healthcare repository, the trail leads to one file. When the sample size calculator script succeeds, Claude reads `waypoints/02_sample_size_calculation.json` and extracts the endpoint type, the sample size per arm (`n_per_arm`) and the total sample size (`n_total`). It also pulls every input assumption: `effect_size` and `std_dev` for a continuous endpoint or `p1`/`p2` for a binary one, along with alpha, power and dropout. The last item is the sample size adjusted for dropout. Claude then uses these results when writing the protocol's operations and statistics sections, so the biostatistician can compare the draft against that JSON file.